A finance director is deciding whether a Claude plugin for wflow.com covers enough of his department's routine jobs. He asks his assistant for a short inventory.

The Wflow plugin in the Claude marketplace includes five skills, and it requires the wflow MCP server:

- `approval-paths` designs, reviews, exports, bulk-edits, creates and copies approval templates.
- `audit-trail` produces an event-history PDF for documents in the "Sent to ERP" state and attaches it.
- `issued-invoices-import` brings in outgoing invoices created in another system.
- `missing-recurring-invoices` finds regular received invoices missing for a month and prepares an Excel basis for accruals.
- `user-management` handles users and roles, including onboarding and delegation.

With this list, the director can match each of the five Wflow skills to the colleague who does that job today.